The IHME GBD connector lets Claude query several kinds of data from the Institute for Health Metrics and Evaluation's Global Burden of Disease (GBD) study. One group is deaths, DALYs, YLLs and YLDs. A second is risk factor exposures and attributable burden. A third covers life expectancy, healthy life expectancy (HALE), child mortality, population and fertility. The last is detailed injury, impairment and pathogen data. The connector also provides Socio-demographic Index (SDI) context for development comparisons.